The account-wide exception for `804820989669`, Anthropic's AWS account, is the proven form of resource control policy (RCP) change for Enterprise Frontier Safeguards (EFS, in beta) customer-owned storage. It exempts every principal in that account from the statement that denies outside principals. A more limited exception should be sufficient, but Anthropic has observed the Claude Console's **Test setup** passing only with the account-wide version.